A trivia game's developer revises the JSON shape of generated questions several times a week, and becomes curious about what stays behind after each call: the prompt, the questions Claude wrote, or the old shapes themselves.

For structured outputs, the feature that makes Claude follow a JSON Schema, the answer comes from its zero data retention (ZDR) status. Eligibility is qualified, and restrictions apply to Covered Models. Prompts and Claude's outputs are not stored. The JSON schema is the only thing cached, for up to 24 hours since last use. A question schema that the game last sent on Monday at noon can therefore stay cached until Tuesday at noon at the latest.

If the game also defines a tool with `strict: true`, the same terms cover it, because strict tool use runs through the same grammar pipeline.